The CONTRIBUTING.md file in the anthropics/claude-code-action GitHub repository names four prerequisites for anyone who wants to work on Claude Code Action, the general-purpose Claude Code action for GitHub pull requests and issues. The first is the Bun runtime. The second is Docker, listed for running GitHub Actions locally. The third is the act tool, which the project's test script installs automatically. The fourth is an Anthropic API key, which is needed for testing.